**Q: In the email agent demo's UI state design, I assumed only actions can write state and listeners just read it. Is that right?**

That isn't how it is designed. The undated UI state proposal for the Claude Agent SDK email agent demo gives `ActionContext`, `ListenerContext` and `ComponentContext` an identical `uiState` object, so actions, listeners and component backend code can all read and write:

```typescript
uiState: {
  get<T>(stateId: string): Promise<T | null>;
  set<T>(stateId: string, data: T): Promise<void>;
};
```

`get` takes a state ID such as `"task_board"` and reads that state. It can resolve to `null`, so your TypeScript code has to handle that case before using the value. `set` takes the state ID plus the data and writes it, resolving with no value. These signatures describe a proposed design.